**Stopping an MCP server from aiming OAuth requests at cloud metadata**

An MCP server chooses the URLs for OAuth discovery, registration, token exchange and revocation, so a hostile one could name a cloud metadata service. In version 2 of the MCP Inspector such a request fails: `169.254.0.0/16`, the metadata services at `100.100.100.200` and `192.0.0.192`, the IPv4-mapped and NAT64 IPv6 versions of these, `fe80::/10` and `fd00:ec2::254` are all refused, as is any scheme besides `http` or `https`. OAuth against loopback, RFC 1918 private or CGNAT addresses still works, since developers test local and LAN servers. The component enforcing this, in the web backend and all Node clients, is the destination guard.